A platform administrator notices research-agent containers still running long after the last user left, and she asks whether they will eventually shut down on their own. For the research-agent server in `claude_agent_sdk/hosting/` of Anthropic's claude-cookbooks repository, they will not. The lifecycle rule in its interface contract reads: "The server does not self-terminate. The orchestrator is responsible for killing idle containers." The orchestrator is the system that runs and manages the containers, so stopping idle ones has to happen there and cannot be left to the server. The local Docker, Modal and Kubernetes tiers all conform to this contract, so the rule holds on each of them. She should make sure that whatever manages her containers kills the idle ones.